**Decision Guide: Does the Graphify Plugin for Claude Fit Your Situation?**

Graphify is a Claude Marketplace plugin that answers questions about code from an indexed graph of your repositories. These questions help establish whether it suits your case.

**Do you meet the requirements?** The plugin works only if you have a Graphify account, can access an indexed workspace, and have a repository ready to query. If any of the three is missing, resolve that first.

**Are you expecting to supply an API key?** None is needed. Claude connects to Graphify through OAuth.

**Do you want to navigate code relationships?** Among the plugin's 24 listed tools are `graphify_find`, `graphify_find_seeds`, `graphify_node`, `graphify_callers`, `graphify_callees`, `graphify_references`, `graphify_imports_exports`, `graphify_file_neighbors`, `graphify_expand`, `graphify_rank_files`, `graphify_trace`, `graphify_render_subgraph`, `graph_stats`, `query_graph` and `shortest_path`.

**Do you need a guarantee of completeness?** Graphify does not offer one. Its results reflect what the indexed graph covers. Impact results and test results are not guaranteed to be complete, and semantic symbol matches are offered as suggestions. If a decision depends on knowing every affected file or test, the plugin's output alone does not establish that.

**Are you counting on repository memory?** This feature lets you recall saved decisions and constraints, and lets you explicitly save a note for later work. Check your workspace plan, because memory features depend on it. Allow also for the possibility of workspace review, which saved notes may require before normal recall returns them.